**`expires_at` in the `container` object**

`expires_at` is a timestamp in the top-level `container` object that a Claude API response includes when Claude runs code with the code execution tool. It sits next to the container's `id`. The timestamp is a shorter rolling value, and it doesn't report the container's 30-day limit. That limit is counted from the creation of the container, so it can't be read from `expires_at`.